**Finding the timing for one specific tool call**

Marta runs the logging stack for a team that uses Claude Code. Her log store shows that a shell command was approved and later finished, and her trace viewer shows many tool spans. She has been pairing them by eye, comparing timestamps, and she often picks the wrong one.

Claude Code's OpenTelemetry export provides a shared key for this. The `tool_decision` and `tool_result` events carry a `tool_use_id` attribute, and so does the `claude_code.tool` span, which is the trace record of one tool call. Joining on `tool_use_id` matches each event to its span.

The spans come from tracing, a beta feature that is off by default. Marta turns it on next to her event export:

```bash
export CLAUDE_CODE_ENABLE_TELEMETRY=1
export CLAUDE_CODE_ENHANCED_TELEMETRY_BETA=1
export OTEL_TRACES_EXPORTER=otlp
export OTEL_LOGS_EXPORTER=otlp
```